# Worked example: one cost report request, line by line

A team with an existing integration wants the cost of chat-style work from the Claude Enterprise Analytics API. The cost and usage endpoints apply to usage-based Enterprise plans, and on seat-based plans they reflect usage credits only. `cost_report` is legacy and remains supported, and new integrations should use the Usage and Cost Analytics API.

```bash
curl -g "https://api.anthropic.com/v1/organizations/analytics/cost_report?starting_at=$START&ending_at=$END&products[]=chat&products[]=cowork&products[]=chat_cowork_unified" \
  -H "anthropic-version: 2026-10-21" \
  -H "x-api-key: $ANALYTICS_API_KEY"
```

**The third `products[]` value.** Chat and Cowork unified brings Cowork's features into claude.ai chat. From the time a user starts using it, their usage moves out of the `chat` and `cowork` figures, although days before the change keep their original product. A filter listing only `chat` and `cowork` leaves that usage out, so the filtered cost could fall while the organization's total cost, total token usage, and overall active user counts stay the same.

**The explicit `ending_at`.** Without it, the range closes at the earlier of two moments: now, or 31 days after `starting_at`. A start 45 days ago would cover only the first 31 days. A start 10 days ago would run to the present, which can be later than the last data refresh.

**The response's `data_refreshed_at`.** The team stores this timestamp beside the results. Anything dated after it is incomplete. It is no guarantee in the other direction, because earlier data might be incomplete as well.

**The label on the result.** Values can be revised after they first appear, and no fixed date makes a month's numbers final. The team therefore shows each figure with its refresh time and requests the range again later.